A market analyst named Tomás wants an AI agent to write a research report on battery recycling. The job could take hundreds of tool calls, and he wonders why a task made of small steps would ever run short of room.

The steps accumulate. Each tool call and its result add to the agent's conversation, and that conversation has to fit in Claude's context window. An agent on a long task therefore needs a way to make its conversation shorter as it goes.

The Claude API offers server-side compaction for long-running work like this. It is a beta feature, enabled with the header `compact-2026-09-04`. Tomás's code checks the conversation size after each response. When the conversation gets close to the context window, the code asks Claude for a summary and swaps it in for the older messages, so the research can continue.